High caseloads or tight deadlines may lead a supervising attorney to favor speed over teaching value. For those situations, the legal-clinic plugin in the anthropics/claude-for-legal repository has a mode in which the skill generates the work product itself while law students learn through reviewing and editing it. The `build-guide` skill ranks this as the fastest and the least pedagogical of its three pedagogy postures, the options that set how much skills do versus students, and names it "assist".